A help desk analyst gets a message from a pilot user: "Is my Claude app using our company's cloud yet, or the old setup?" The company is running Claude Enterprise and Claude Desktop on 3P side by side, so either answer is plausible. In Claude Desktop on 3P, the app routes all model inference through a third-party provider the organization configures.

Claude Desktop's diagnostic report answers the question:

1. On the device, choose **Help > Troubleshooting > Generate Diagnostic Report**.
2. Open the exported file.
3. Read `deployment-mode.txt`, which shows whether the app is in third-party mode.

This check is part of the pilot phase of a migration. The same report includes `managed-config.txt`, which admins using MDM compare with the values they set.